After a one-line config change, a CAD design helper on `claude-opus-5-5` stopped returning errors. Its developer closed the ticket, though the app still rewrites part of the history on each turn.

The line set `prefix_mismatch_behavior: "drop_block"` under `thinking.block_binding`, part of preserved thinking on the Claude API. It drops replayed `thinking` blocks whose preceding conversation changed, so requests keep succeeding, but the edit remains and carries costs:

- `claude-opus-5-5` can spend more output tokens working out reasoning it can no longer read, on every turn if something changes on every turn.
- Dropping invalidates the prompt cache from the first dropped block onward.
- Output quality and latency can be affected.

The ticket should be reopened, the per-turn rewrite found and removed, and `drop_block` kept only while that fix is under way.